**I heard Warp's agents on Claude actually rewrite their own skills after people correct them. Have I got that right?**

That matches the description on claude.com of the webinar "How Warp builds self improving agents on Claude". According to that page, Warp built agents that study how your team corrects them and then rewrite their own skills so that they do better next time. The page sets this against the usual pattern: "Most teams deploy an agent, watch it work, and move on." In Warp's design the corrections that a team makes become the material the agent studies, and the skills are the part that gets rewritten.